Discernment-nudge, a skill in Anthropic's anthropics/skills GitHub repository, restricts its output format to plain text only. The nudge, meaning the follow-up questions Claude appends to an answer, takes no blockquote, no headings, no extra framing, no HTML and no emoji. The skill's stated aim for this format is that the nudge "should read as a light suggestion, not a boxed warning."